Imagine a research agent that keeps pulling in pages from a few low-quality sites. Naming those domains in a blocklist keeps them out. The reverse approach, an allowlist, confines the agent to the domains you name. Both are optional restrictions on web search and fetch, the built-in tools in Claude Managed Agents (beta) that let Claude search the web and retrieve content from URLs.